A developer may meet a platform where the standard Claude API rate limits carry over, yet billing and limit management follow their own procedures and Fast mode cannot be used. That combination describes Claude Platform on AWS. Request volume there can be planned from the standard rate limits, while questions about charges or managing limits need the answers specific to that platform.